**Q: What's a "capability uplift" skill?**

It is one of the two categories that Anthropic says Agent Skills generally fall into, the other being encoded preference skills. A capability uplift skill helps Claude do something that the base model either can't do or can't do consistently. Such a skill works by encoding techniques and patterns that produce better output than prompting alone. Anthropic points to its own document creation skills as good examples. It described the two categories in its March 3, 2026 announcement of skill-creator enhancements, noting that the distinction matters because the two types may need testing for different reasons.